`updated_at_gte` is the filter that narrows the Admin API's list of Claude Academy enrollments to those that changed since a given time. On each later run, a Claude Enterprise organization passes the largest `updated_at` read so far. In Anthropic's Python SDK:

```python
client = anthropic.Anthropic()

last_updated_at = "2026-10-08T18:04:10.250000Z"

enrollments = client.organization.academy.enrollments.list(
    updated_at_gte=last_updated_at,
    order_by="updated_at",
    order="asc",
    limit=1000,
)
```

Here `last_updated_at` holds that timestamp from the earlier runs.